# Review notes: alert rules for Claude Code retention sweeps

A teammate proposed four rules for `claude_code.retention_sweep`, the OpenTelemetry event that Claude Code v2.1.227 or later logs when it cleans up data older than `cleanupPeriodDays`.

**Rule 1: "Alert on every session without a sweep event."** This would fire constantly. The sweep runs in the background, once per session at most. When any session on the machine has swept in the previous 24 hours, Claude Code waits at least 10 minutes, so shorter sessions emit nothing. Runs of `claude -p` with `--bare` never sweep. A missing event also doesn't mean "nothing to delete", because a run with no deletions still reports.

**Rule 2: "Label `artifacts_deleted` as files removed."** Label it as a minimum. It totals the items deleted across the covered data directories, session files included, but a removed directory tree can count as one item in some sweeps, and a few cleanup passes aren't counted.

**Rule 3: "Alert when `files_retained_fresh` is above zero."** Drop this rule. The attribute counts inspected files that are still within the retention period, and a nonzero value is the ordinary steady state. It is also a floor, since only per-file sweeps contribute.

**Rule 4: "Mark the machine clean when `files_past_cutoff` is zero."** Zero doesn't prove that. The attribute counts expired files the sweep failed to delete, for reasons like a permission error or an open file, but a failed removal of an entire directory goes to `error_count`, the number of errors in listing or deleting files. Watch both. In the other direction, each stale folder found under `skills/synced/` or `plugins/synced/` raises `files_past_cutoff` whether or not it was moved to the trash. Beyond those folders, a positive value means files outlived the retention period.